The legal-clinic `deadlines` skill, from Anthropic's claude-for-legal repository, bases its deadline calculations and warning thresholds on the jurisdiction set in the clinic's `CLAUDE.md` configuration file. It cautions that deadlines, tolling rules, computation-of-time rules and local court practices vary materially by jurisdiction and by specific court. When a matter involves a different state, a specific court's local rules, or a federal vs. state forum question, the skill says to confirm the deadline against the governing rule with the supervisor before relying on it.